Host-based access is the model that Claude Managed Agents (beta) environments use for networking: permission attaches to a host, not to an operation. Once a host is allowed, the sandbox can upload to it, for example with `git push` or by publishing a package. The sandbox can also use whatever credential a command supplies, including one that someone hid in text the agent reads. As a result, a prompt injection could copy files out through any host the sandbox can reach.